Getting a PIN or API key onto a web page during a Claude browser task is handled by the browser itself: it fills the value in on the page once the user has typed it. The place where the user types it is Claude's secure form for PINs and API keys, announced by Anthropic on Dec 18, 2026 as an alternative to pasting such values into the chat.